**A teammate told me the contributor agreement for claude-code-playground flatly bans anything I didn't write myself. Is that true? I'm new to these agreements.**

Your teammate is mistaken. Section 7, "Third-Party Work," of the Individual Contributor License Agreement v2.2 for Anthropic's claude-code-playground repository provides a route for work that is not your original creation. You may submit it to Anthropic, PBC, but separately from any Contribution, the agreement's term for original work of authorship that you intentionally submit.

With that separate submission, you identify the complete details of where the work came from and of any license or other restriction you are personally aware of. The agreement's examples are related patents, trademarks, and license agreements, and it says the list is not limited to those. The work must also be conspicuously marked as submitted on behalf of a third party.